A platform engineer at a logistics firm runs Claude Code, Anthropic's terminal coding tool, through Amazon Bedrock. Months ago she added an environment variable to every developer's shell profile so the team could use auto mode, the permission mode that relies on a classifier. She is cleaning up those profiles and wonders whether the line is still needed.

It is not needed from Claude Code 2.1.207 onward. That release made auto mode available on Bedrock, Vertex AI and Foundry without the `CLAUDE_CODE_ENABLE_AUTO_MODE` opt-in, so she can remove the variable once the team runs 2.1.207 or later.

The change also affects administrators who never set the variable. Leaving it unset no longer keeps auto mode unavailable on those three providers. A team that wants auto mode off should disable it with the `disableAutoMode` setting in Claude Code's settings.